Adalat AI, a legal-tech nonprofit working with courts in India, uses Claude on two fronts, according to Anthropic's case study. Claude Code accelerates the organization's internal engineering. The Claude API powers a national helpline on WhatsApp that puts court case information directly into the hands of litigants, the people who are parties to those cases.